**Encryption and remote control limits in the Zoom Meeting SDK for Web**

The Zoom Meeting SDK for Web has two features that no browser or platform supports: end-to-end encryption (E2EE) and being remote controlled. Encryption with TLS 1.2 + AES-GCM, by contrast, is supported on Chrome, Firefox, Safari, Edge, iOS/iPadOS and Android. These entries come from the feature matrix in the browser support reference that ships with the Zoom plugin, a partner-built Claude plugin in the anthropics/knowledge-work-plugins repository for building and debugging Zoom integrations.